**Listing `.claude` in `worktree.sparsePaths`**

Claude Code's `worktree.sparsePaths` setting limits new git worktrees to the directories you list plus root-level files. Include `.claude` among the entries so that each worktree also has the repository's `.claude/settings.json` and `.claude/rules/`. This example checks out `.claude`, `packages/my-app`, and `shared/utils`, along with the files at the repository root:

```json
{
  "worktree": {
    "sparsePaths": [".claude", "packages/my-app", "shared/utils"]
  }
}
```